# Approving, denying and blocking a directory connector: a comparison

The beta Claude API gives an organization several ways to act on a directory connector that members may request. A Connector Request is what members raise by asking for a connector, and a Connector Request Block stops them from asking.

| Action | Call | Effect |
|---|---|---|
| Approve | `POST /v1/organizations/connector_requests/{directory_connector_id}/approve` | Enables the connector for the organization and approves every waiting member |
| Deny | `POST /v1/organizations/connector_requests/{directory_connector_id}/deny` | Denies every waiting member |
| Deny with `block` | The same deny call | Denies every waiting member and also blocks the connector, so members can no longer ask for it |
| Set a block | `POST /v1/organizations/connector_request_blocks/{directory_connector_id}` | Blocks the connector whether or not any member asked for it |
| Delete a block | `DELETE /v1/organizations/connector_request_blocks/{directory_connector_id}` | Removes the block, so members can ask again |

Two routes therefore lead to a blocked connector. Denying with `block` answers an existing Connector Request and blocks in the same call. Set Connector Request Block needs no request at all, so an organization can block a connector that nobody has asked for.

Blocks can be inspected as well as changed. `GET /v1/organizations/connector_request_blocks` lists the organization's Connector Request Blocks, with the most recently set at the top, and `GET /v1/organizations/connector_request_blocks/{directory_connector_id}` retrieves the block for a single directory connector.